Look in the mirror before leaving the house and take off one accessory: this advice, credited to Chanel, is offered to Claude as a model of restraint when it designs user interfaces. It sits among instructions about self-critique and about removing decoration the brief does not call for. The document that cites it is the frontend-design skill, found in the Frontend Design plugin of Anthropic's claude-plugins-official repository.